# Troubleshooting: Setup Checks for `app.registerTool` in an MCP App

**Situation.** You tried to add an app tool (a tool that lets Claude change what your open MCP App displays) with the MCP Apps SDK and a schema library, and the setup isn't working. Go through these checks on the script of the view, which is the rendered instance of your UI in Claude.

**Did you call the right function?** The SDK has a near-duplicate name. `registerAppTool` runs on your server and registers the tool that opens the view. An app tool comes from `app.registerTool`, which runs in the view.

**Is the SDK recent enough?** Releases of `@modelcontextprotocol/ext-apps` before 1.7.0 don't meet the requirement for `app.registerTool`. Upgrade to 1.7.0 or later.

**Does registration come before the connection?** The view declares the `tools` capability when it connects if `app.registerTool` has already been called. The script should register first and run `await app.connect()` afterward.

**Is the input schema of the accepted kind?** It must be a schema object from a library that implements Standard Schema and can output JSON Schema. With zod, that means version 4.2 or later.

**Was the script bundled?** Imports of `@modelcontextprotocol/ext-apps` and `zod` by package name can't be resolved by a browser, so the script needs a bundler. A view that gets the SDK from a CDN should use the `onlisttools` and `oncalltool` handlers in place of `app.registerTool`.

**If every check passes,** consider access: some organizations and conversations don't have app tools.